The tool policy of the math-olympiad skill, in Anthropic's anthropics/claude-plugins-official repository, has solvers and verifiers use thinking only in the tight-budget workflow. The skill's rationale is "Competition math is reasoning." Computation is reserved for the skill's deep mode, and even there it is bounded. As an example, the skill says a doubly-exponential recurrence can't be computed past about n~30, and it tells Claude to work mod 2^m instead.